# What Inference hooks send to an organization's endpoint

Inference hooks forward material from Claude requests to an endpoint that an organization runs, and inference waits for that endpoint's verdict. When the configuration is created or updated, the Compliance API feed (`GET /v1/compliance/activities`) records an `inference_hooks_config_updated` activity. Several of its fields describe what reaches the endpoint.

**Prompts and tool calls.** `validate_prompts` covers both, so when it is off the endpoint receives neither. On a save, the field is null or absent only when three things hold together: the save left the setting out, prompt validation is on, and the setting is not available to the organization. On the record written when the organization's Inference hooks setting was turned on (which sets `enabled` to false), it is null or absent unless prompt validation was off or file validation was on.

`validate_tool_calls`, when on, sends the tool calls that the model requests to the endpoint before they run, and the verdict is applied as it is for prompts. Configurations created once the setting is available start with it on. Null means that tool calls are not validated, because nothing was saved (as in a configuration older than the setting) or the setting is not yet available.

**Files.** `validate_file_uploads` says whether uploads are validated, `send_file_content` whether content accompanies the metadata, `file_upload_max_bytes` gives the size limit in bytes, and `file_upload_verdict_timeout_ms` gives the milliseconds an upload waits for a verdict. Each is null or absent when a save omitted a setting that is unavailable to the organization, and on the turn-on record unless file validation was on.

**Sending without blocking.** In shadow mode, prompts and files or their details still go to the endpoint, but no verdict blocks a request or an upload. `shadow_mode` reports the state after the change, or null when the update left it unchanged.